Picture a long block of text saved on disk that needs to become the value of a string field in a Claude API request. Copying it into the command line is unnecessary when working with Anthropic's `ant` command-line tool, because the tool can inline a file's contents into string fields. The mechanism for pointing at the file is called an `@path` reference.